The RainFocus connector, according to its Claude marketplace listing, lets Claude look up attendees and speakers, query session schedules and room assignments, check session and room capacity, monitor on-site check-in status, and review exhibitor and booth records. The listing says all of this comes live from the user's RainFocus event, without CSV exports or manual API wiring.